**Training for engineers building production MCP servers**

An engineer who is comfortable with async programming patterns and already has a basic grasp of how Model Context Protocol (MCP) servers and clients work meets both prerequisites for Claude Academy's advanced MCP training. When that engineer is building MCP servers for production and needs the protocol's advanced capabilities, the matching course is "Model Context Protocol: Advanced topics".